The `Edit` tool in Claude Code changed in version 2.1.89 (April 1, 2026) to work on files viewed via `Bash` with `sed -n` or `cat`, with no separate `Read` call required first. The Bash tool was improved in that release too: it warns when a formatter or linter command modifies files that were previously read, which prevents stale-edit errors.